A contractor maintaining a recruiting app bumps the Anthropic Java SDK, and the code that links Claude user records to the app's own account IDs breaks. Three fields it relied on are gone.

Version 3.18.0 of the SDK, released on 2026-12-07, removed them from beta user profiles. Each has a replacement:

| Removed | Use instead |
|---|---|
| `trust_grants` (and its type) | `programs` |
| `external_id` | `external_user_details.reference_id` |
| `external_user_onboarded_at` | `external_user_details.onboarded_at` |

For the account link, he switches from `external_id` to `external_user_details.reference_id`. Pinning an older beta value is a poor shortcut: passing `user-profiles-2026-08-18` or `user-profiles-2026-09-04` returns that older format, which the SDK's types in 3.18.0 do not describe.